**Why tools from the stdin body disappear when you add `--tool`**

You define `tools` for a Managed Agent (beta) in a YAML file, add one extra tool by flag, and the request carries only the extra one:

```sh
ant beta:agents create \
  --tool '{type: custom, name: search_docs, description: Search the docs, input_schema: {type: object, properties: {query: {type: string}}}}' \
  < agent.yaml
```

The cause is the merge rule in the `ant` CLI for the Claude API. It combines the stdin body with flags, and a flag takes precedence over the matching top-level scalar or array field. An array flag swaps out the whole stdin array, so list every element in one place.